**Worked Example: Two Calculator Calls in One Claude Response**

An application built on the Claude API offers a calculator tool, and a user asks, "What's 10 + 10 and what's 30 + 30?" Claude can request several tool calls in a single response, so it might send two separate tool use blocks, each one a request for the application to run the calculator. Every block has its own unique ID:

- `ab3` asks for 10 + 10
- `po9` asks for 30 + 30

The application runs both calculations and builds one tool result block per request. Such a block has `"type": "tool_result"` together with `tool_use_id`, `content` and `is_error`. Suppose the server reports `po9` first. In Python, the two blocks look like this:

```python
result_po9 = {
    "type": "tool_result",
    "tool_use_id": "po9",
    "content": "60",
    "is_error": False
}

result_ab3 = {
    "type": "tool_result",
    "tool_use_id": "ab3",
    "content": "20",
    "is_error": False
}
```

The values are written as "60" and "20" because `content` holds the function's output converted to a string. A calculator function that returns the number 60 needs that conversion before its output goes into the block.

The reversed order causes no confusion. Each `tool_use_id` must equal the ID of the tool use block that requested the call, and Claude pairs results with requests by that ID. It connects 60 with 30 + 30 through `po9` and 20 with 10 + 10 through `ab3`, even though the requests arrived as `ab3` then `po9` and the results went back as `po9` then `ab3`.